Halfway through a migration, a knitting-pattern helper has two generations of code live at once. The old prompt builder still marks the final message block for reuse, while the new request wrapper adds a request-wide setting. The developer wonders whether the overlap must be cleaned up before release.

It can ship as long as both lifetimes agree. In Claude's Messages API, a top-level `cache_control` field enables automatic prompt caching, which puts a cache breakpoint on the last cacheable block. When the last block already has an explicit `cache_control` with the same TTL (cache lifetime), the top-level field simply does nothing and the request raises no error. Using `{ "type": "ephemeral" }` in both places, the 5-minute default, meets that condition.

The overlap turns harmful only if the TTLs diverge. Adding `"ttl": "1h"` to just one of the two produces a 400 error.